With a company's 10-K filing saved on her desktop, a buy-side modeler needs a spreadsheet of projections she can open, inspect and later use for valuation.

Task 2, Financial Modeling, of the initiating-coverage skill fits this need. The skill lives in the equity-research plugin of Anthropic's anthropics/financial-services repository and divides a first-time coverage report into five separately requested tasks. Task 2 has one prerequisite: a 10-K or access to financials. It builds a projection model and delivers it as an Excel file (.xlsx) with 6 tabs, which is the task's only deliverable.

The modeler does not have to run company research first, because the skill notes that Tasks 1 and 2 can be run in any order. The file also matters afterward: Task 3 (Valuation Analysis) requires it and adds its own tabs to it.